**Q: I just got the filesystem thing connected in Claude Desktop. Do I need to learn commands to use it?**

No commands are needed. Once the Model Context Protocol (MCP) Filesystem Server is connected to Claude Desktop, you ask for file work in plain language. Three requests to start with:

- "Can you write a poem and save it to my desktop?" Claude composes a poem and creates a new text file on the desktop.
- "What work-related files are in my downloads folder?" Claude scans your downloads and identifies the work-related documents.
- "Please organize all images on my desktop into a new folder called 'Images'" Claude creates the folder and moves the image files into it.

The server reaches only the directories listed in its `args` in `claude_desktop_config.json`, and Claude asks for your approval before each file operation.